Priya, a risk officer at a logistics company, had a question for the team proposing to use an Anthropic model. She had heard that Anthropic offered something pairing zero data retention with a way of catching people who abuse the model, and she wanted to know whether both came in one package or had to be chosen between.

The offering she had in mind is Enterprise Frontier Safeguards, abbreviated EFS. According to Anthropic, EFS combines zero data retention (ZDR) with what the company calls state-of-the-art safeguards for detecting misuse. The two parts come together in the one offering, so Priya's team would not be picking retention terms at the expense of misuse detection. The description "state-of-the-art" is Anthropic's own characterization of those safeguards.